**Rewinding a message thread conversation**

Imagine that an agent's last three turns went wrong and you want to resume from before them. With the SDK helper for Claude API message threads (beta, server-held conversations), a fork won't do this, since it copies every turn to date. The way back is a new thread whose `messages` stop at the point you want to keep. Get the starting material from `thread.params` in Python (`thread.Params` in C# and Go, `thread.params()` in Java, `$thread->params()` in PHP) and cut `messages` back.